**My `privacy-legal` setup won't get wiped when the Claude for Legal plugin updates, correct? And where does it live?**

Correct, the configuration survives plugin updates. The `privacy-legal` plugin keeps it, under the name practice profile, in this file:

```
~/.claude/plugins/config/claude-for-legal/privacy-legal/CLAUDE.md
```

The `cold-start-interview` skill writes that CLAUDE.md during setup. It draws on two inputs: your answers in the interview, and the seed documents it reads, which are your privacy policy, your data processing agreement template and one reference privacy impact assessment.